To confirm that one particular Messages API request on the Claude API carried an end customer's user profile ID, look for a **User profile** value on that request's entry. The check reaches back 30 days, and it isn't available for requests from batches, Claude Managed Agents, the Claude Agent SDK or Claude Code, which aren't listed. You find these entries in the Claude Console, on the **Logs** page.